For a tennis coach's scheduling helper, Claude navigates park district websites to check court availability. The very first test request holds a single sentence of instructions, yet its input runs past six thousand tokens. The developer starts hunting for a stray document in his prompt.

Nothing stray is there. The helper uses the browser use tool, and declaring `browser_toolset_20260801` with its default members adds about 6,600 input tokens to a request. On Claude Sonnet 5 the figure is about 6,670, and on the other supported models it is about 6,610. These tokens pay for the definitions of the toolset's member tools and for the tool use system prompt that the Claude API adds to enable tools.

He can treat this amount as the baseline of each request that declares the toolset. The response `usage` shows the exact count.